**Uploading a skill folder from disk**

When a custom skill for Claude exists as a folder on your machine, with its `SKILL.md` instructions and any scripts or templates, the upload needs two things: the folder's path and a name that people can read. The Anthropic Python SDK has a helper in `anthropic.lib` that accepts the path, called `files_from_dir`. Its result goes to the `files` argument, the readable name goes to `display_name`, and both are arguments of `client.skills.create`. The Claude Cookbook's custom Skills tutorial of October 15, 2025 uploads skills this way.

```python
from anthropic.lib import files_from_dir

skill_path = "path/to/skill"
skill = client.skills.create(display_name="My Skill", files=files_from_dir(skill_path))
```